A university lab manager has read how blocked requests behave on Claude Fable 5.2 and plans to paste the same explanation into a handbook for students who use Claude Opus and Claude Sonnet models. He figures one set of rules covers every Claude model.

It does not, because Anthropic builds its safeguards to match the capabilities of each model. The checks described for Claude Fable 5.2, Fable 5.1, and Fable 5 apply to those Mythos-class models, which perform at a very high level in areas including cybersecurity and biology. Opus has its own safety systems. For the handbook, he should consult the separate Claude Help Center articles "Why Claude switched models in your conversation with Opus models" and "Why Claude switched models in your conversation with Sonnet models," and write each model family's guidance from its own article.